An engineer at a freight-routing company moved an agent's sandboxes onto in-house machines. The agent keeps notes about carriers, and the engineer asks who puts those notes on disk now that the sandbox is no longer Anthropic's.

With Claude Managed Agents, a beta on the Claude API, those notes belong in a memory store attached to the session. On a self-hosted environment the worker, which is the process that the company runs to claim sessions, takes over the job from Anthropic's infrastructure. It downloads each attached store into the sandbox and syncs the agent's changes back to the store.

The company therefore needs a worker that mounts memory stores: `ant` CLI 1.33.0 or later, or `EnvironmentWorker` from the Python, TypeScript, or Go SDK. Attaching stores works as on cloud environments; what changes is who materializes them.